After two robotics teams merge, a developer combines their assistants into one. The joined configuration has 140 tool entries, 310 packaged skills and 22 tool servers, and both teams had called one of their servers "github".

Claude Managed Agents (beta) caps each array on an agent's CreateAgent body. `tools` holds at most 256 entries and `skills` at most 500, so those two lists fit. `mcp_servers`, the list of MCP tool servers, holds at most 20, so at least two of the 22 must go.

MCP server names must also be unique within the agent, so the duplicate has to be removed or renamed. A single entry looks like this:

```json
"mcp_servers": [
  {
    "type": "url",
    "name": "github",
    "url": "https://api.githubcopilot.com/mcp/"
  }
]
```

Dropping the second `github` entry brings the count to 21, which is still one over the cap.